The privacy-legal cold-start-interview skill in anthropics/claude-for-legal separates two kinds of question. Quick tap-through ones include controller vs. processor and regulatory footprint. Others need typing or an upload: the privacy policy, the data processing agreement (DPA) template, a reference privacy impact assessment (PIA), DPA negotiating positions and the systems list for data subject access requests. For the second kind, Claude is told to say that it will wait and not move on until the user responds. A seed document can be pasted, shared as a file path or URL, or deferred with "skip for now," which flags the gap in the practice profile.